A rep may want Claude to state account facts only when they appear in a project file, email, or the CRM, each with its origin and date, and to label everything else unconfirmed. The rep may also want pipeline coverage, deal size, forecast category, and discount limits kept out of customer-readable material, and nothing sent or updated without being asked first. All of these rules can be written once as the instructions of a Claude territory project, where each new chat in the project uses them.